Whether a company builds on AWS, Google Cloud or Microsoft Foundry, or calls the Claude API directly, it has a route to the same legacy Sonnet model. On the AWS side there are two options, Claude Platform on AWS and Amazon Bedrock (bedrock-runtime). Claude Models on Google Cloud also comes in two variants, one Anthropic managed and one Google managed. Adding Microsoft Foundry and the Claude API brings the count to six, the full set of platforms that serve Claude Sonnet 4.6.